Reusing an existing Microsoft Entra app registration as the Claude API audience carries a risk: it may emit v1.0 tokens. Their claims differ in name and value from the v2.0 tokens that Anthropic's Entra federation setup is built around. The setting that requests v2.0 is `api.requestedAccessTokenVersion=2`. One command applies it and also gives the registration, identified by `APP_ID`, its identifier URI:

```bash
az ad app update --id "$APP_ID" --identifier-uris "api://$APP_ID" --set api.requestedAccessTokenVersion=2
```